**Q: I just cloned anthropic-sdk-typescript and can't tell what was written by people and what came from a code generator. Which is which? And where is the version number kept?**

The repository's contributor guide, CLAUDE.md, says that `src/lib/` and `examples/` are hand-written and that the generator never touches them. The generator's own files are not purely generated, though. They have custom code mixed in, including `src/client.ts` and files under `src/core/`, `src/internal/`, and `src/resources/`. The version lives in three files: `package.json`, `src/version.ts`, and `.version-manifest.json`.